`scripts/comment.py` is a helper script in the docx skill of Anthropic's anthropics/skills GitHub repository, the skill Claude loads to create, read and edit Word documents. Its job is to add comments to a .docx file. According to the skill, a comment in Word needs six files that refer to one another, and Claude is told to let the helper create them. The script can run against an unpacked directory or against a .docx file.